In a set of shared notes, a physics student meets a sum that looks as though it grows without limit. The author disposes of it in one line by bounding it with the zeta function, and she cannot decide whether to believe him.

Anthropic's math-olympiad plugin, in the claude-plugins-official repository, lists a check for this among its verifier patterns: Pattern 6, "Divergent sum behind analytic continuation". When a divergent-looking sum is "bounded by ζ(s)" or something similar, evaluate the bounding function at the boundary of the claimed range. She does it mentally, substituting the boundary value of the parameter into the bounding expression. A pole or ∞ there means the original sum diverges, whatever the continued function says elsewhere.

The pattern catches claims like "Σ 1/n ≤ ζ(1)", because ζ(1) is a pole. As the file puts it, "The analytic continuation of a sum is not the sum."